**What happens when an agent's web tool meets a disallowed site**

A site excluded by a domain list shows up differently in the two web tools of Claude Managed Agents, which uses the `managed-agents-2026-04-01` beta header. Search leaves the matching results out of what `web_search` returns. Fetching fails visibly: if `blocked_domains` on `web_fetch` holds `ads.example.com` and the agent requests a URL on that host, an error result goes back to the agent. You can recognize this case from an `agent.tool_result` event that has `is_error: true` and content naming `url_not_allowed`.